# Worked example: one Linux machine, two secret stores

Priya runs the MCP Inspector's web client on a Linux machine over SSH, with no D-Bus session and no secret store variables set.

**First launch.** The keychain probe fails, as it also does on Linux lacking libsecret or a running Secret Service and on Android/Termux. The Inspector automatically uses `~/.mcp-inspector/secrets.json`. Two warnings appear on stderr: one for the keychain fallback, and one because the file is unencrypted, since she supplied no key. The startup banner carries its usual `Secrets:` line. In Server Settings, the footer naming the store shows as a warning, as it does in Client Settings and the Add / Edit / Clone server dialogs. A memory-only, loosely permissioned or unreadable store would trigger it too.

**Working in parallel.** She starts `mcp-inspector --cli` next to the web session. The two processes take turns through a lock beside the file and read back each write to verify it.

**What the mode covers.** The file is `0600`, re-tightened at each startup; a failure (another owner, a read-only mount) would show in the log and footer. Other non-root users are shut out. Root, home directory backups or copies, and anything running as Priya, including the stdio servers that the Inspector starts, are not.

**Restoring a keychain.** She installs libsecret, runs `gnome-keyring` as the Secret Service, and launches the Inspector inside a desktop session. On that start, the file's secrets move into the keychain and the file is deleted.

**Result.** Her entries now sit under the service name `mcp-inspector` and survive restarts. This is the store that most desktop installs use. KWallet also serves on Linux, while macOS uses Keychain and Windows uses Credential Manager.